A backend engineer for a recipe subscription app has clicked together a meal-planning agent in the browser. His team prefers to keep configuration in its repository, so he opens a text editor beside the browser and starts guessing how each form field would look in a request.

The guesswork is unnecessary. While an agent is being configured, the Claude Console agent builder for Claude Managed Agents (beta) shows the equivalent API request. As he picks a model, writes the system prompt, and chooses MCP servers, tools and skills, Console displays the request that corresponds to that configuration. He keeps adjusting the meal-planning agent visually, and once he is satisfied with it, he copies the displayed request into his code. Managed Agents requests need the beta header `managed-agents-2026-04-01`.